**Q: I'm writing the on-call runbook for our EFS offering. What should the entry say for "tried to read a message, got a 404"?**

Have it branch on who holds the bucket. For a platform that offers Enterprise Frontier Safeguards (EFS) to its customers on Claude Platform, a 404 error on reading a message leads to one of two paths:

- **Your organization holds the bucket:** look in that bucket for the message's Transcript.
- **Your customer holds the bucket:** the customer reviews it.

Add a note that retrying won't help in two situations. An access token can't read a message in the organization that carries your customers' traffic. And no key or access token can read a message from a workspace that is linked to a user profile, or was linked to one in the past.